Tomás builds booking software for a bicycle repair shop, and the owner wants customers to get a text when a bike is ready. The shop uses Zoom Phone, so Tomás looks for the call that actually sends something.

Only one candidate exists under the SMS tag, the group of seven SMS operations in the Zoom Phone API. The other six are all `GET` requests for sessions and messages. The sending operation is summarized as "Post SMS message" and has the operation ID `postSmsMessage`:

```
POST https://api.zoom.us/v2/phone/sms/messages
```

The Phone reference file in the Zoom plugin for Claude, which mirrors Zoom's official API Hub OpenAPI document, gives this method and path. It also advises checking the API Hub operation page for the exact scopes before implementation, so Tomás should look up `postSmsMessage` there before writing his request.